Unless you configure a permission policy, the pre-built tools of a Claude Managed Agents (beta) agent run under the default one, `always_allow`. Keep that in mind before granting them, since they let the agent search the web, read files and write code, among other things. All of these abilities arrive together as one toolset. You request it by placing an object whose `type` is `agent_toolset_20260401` inside the agent's `tools` list, written as `{"type": "agent_toolset_20260401"}`.